The `for event in stream` loop in Python reads a self-hosted Claude Managed Agents session's events over one connection and has no reconnection logic of its own:

```python
with client.beta.sessions.events.stream(session_id) as stream:
    for event in stream:
        print(event.type)
```

In this code, `client` is an `Anthropic()` instance and `session_id` is the session's ID. The limitation matters because your server can close a stream that has gone 10 minutes with no events. A close of this kind can happen while the agent is still at work.